**`disableNonessentialServices` and the Code tab's pull request bar**

`disableNonessentialServices` ("Block nonessential services") affects the pull request bar in the Code tab of Claude Desktop on 3P (third-party deployments). With the key on, the bar stops updating or adding GitLab merge requests and Gerrit changes. GitHub pull requests still show. The key does not fully cover Claude Code, which may still check GitLab or Gerrit unless `disableNonessentialTelemetry` ("Block nonessential telemetry") is on as well.